**Letting eval results pick the amount of thinking**

A developer with eval scores in hand can use them to decide how hard Claude Opus 5 should think. When quality holds with less thinking, the `low` and `medium` effort levels give strong results while consuming a fraction of the tokens and latency that higher settings need. When the work is demanding coding or a demanding agentic task, moving up to `xhigh` is warranted. The baseline for this comparison is `high`, the default value of the effort parameter on Claude Opus 5.